Beatriz leads a team that writes its conventions down in `CLAUDE.md` files, some at upper levels of the repository and some in subfolders. Each time she asks about a utility file, she pastes those conventions in by hand so that they're taken into account.

With Claude Code, an `@` file reference makes that step unnecessary. Referencing a file with `@` also adds the `CLAUDE.md` in that file's directory and in its parent directories to the context. Suppose she sends this:

```text
Explain the logic in @src/utils/auth.js
```

Along with including `auth.js` (provided it is within the size limits for `@` references), Claude Code adds any `CLAUDE.md` in `src/utils` and in the directories above it, such as `src`.